Tomás, a financial analyst, often begins by asking Claude a loose question about quarterly numbers and only later realizes the job involves files or a bit of code. He wanted to know what happens at that turning point, and where the work runs.

His company uses Claude Enterprise with Unified Claude turned on. Unified Claude is Anthropic's single experience for chat and Cowork, and in it every conversation starts as a chat. When a task needs code or files, Claude continues it in a cloud sandbox that Anthropic manages. So Tomás opens a conversation as usual, without choosing chat or Cowork first. His early questions are handled as chat, and once the task calls for code or files, Claude carries it on in the Anthropic-managed cloud sandbox.